**Q: I ran the same latency benchmark twice against the Claude API and got different numbers. Did I break something?**

Probably not, because latency on the Claude API is nondeterministic. Anthropic's latency optimization cookbook (November 2, 2026) saw the same thing: most of its demos reported the median of a few runs, and results between models moved from round to round. Read your benchmark for direction first, since whether a lever helped or hurt is more reliable than exactly how much. Running more trials reduces the noise, but it can become cost-prohibitive, so weigh the extra precision against the API spend.